Two file IDs exist once an upload has been mounted into a Claude Managed Agents session, and seeing a different one in the create response is expected behavior. Passing `{ type: 'file', file_id: uploaded.id, mount_path: '/data.csv' }` in `resources` duplicates the file for that session at creation time. The duplicate is cleaned up by garbage collection along with the session. The original is identified by `uploaded.id`, while the session-scoped copy is the one reported in `session.resources[0].file_id`.